# Setting a destination's span size cap in the Console

To change how much content the Claude API puts into each OpenTelemetry span that it sends to a destination, take two steps in the Console while adding that destination:

1. Choose **Full content** for **Span content**, so that spans include model prompts and responses.
2. In the **Traces** section, go to **Advanced** and fill in **Maximum content size in MB**.